`ANTHROPIC_GOOGLE_CLOUD_WORKSPACE_ID` is an environment variable for the `AnthropicGoogleCloud` client of the Anthropic Python SDK. That client serves Claude Models on Google Cloud (Anthropic managed) and is in beta. The variable provides the workspace ID, which you can also pass as `workspace_id` to the constructor. Extra dependencies are installed through the `google_cloud` extra, spelled with an underscore.

```bash
pip install "anthropic[google_cloud]"
export ANTHROPIC_GOOGLE_CLOUD_WORKSPACE_ID="your-workspace-id"
```

```python
from anthropic import AnthropicGoogleCloud
```